To squeeze a pile of meeting transcripts into one call, Andrei compresses the request body before sending it. The upload shrinks to a fraction of its size, and he expects the size problem to be gone. The call still fails with HTTP 413.

The Claude Messages API (`POST /v1/messages`) returns `request_body_too_large_after_decoding` in `error.details.error_code`. The compressed body exceeds the request size limit once it is decoded, so a small upload doesn't help when the decoded content is over the limit. Andrei has to send less content per request, for example by spreading the transcripts over several calls.

Encoding faults have separate HTTP 400 codes: `request_body_encoding_invalid` when the body is not valid for its `Content-Encoding`, and `request_body_encoding_unsupported` when that `Content-Encoding` is not supported.